Costs fell on an apartment-maintenance triage bot after one large commit, but some answers got worse, and nobody can say whether the shorter output format or the reduced thinking caused it.

A Claude API cost-optimization pass avoids that puzzle by producing one diff per lever, so that each effect on cost or quality can be attributed to a single change. The developer splits the commit: the output-shape edit becomes one diff and the lower `effort` setting another.

Every diff then carries one of three tags:

- *applied and measured*, where the runs were approved and carried out
- *proposed*, where they were not approved
- *needs an eval*, where a tradeoff lever has no eval to be tested against yet

With an eval in place, the team tries one change at a time and keeps or reverts each.